A small team is building a research assistant for a real estate agency. One part answers an agent's questions in a chat window, and the team wants to write and control every step of that loop themselves. The other part compiles neighborhood reports in the background over a long stretch, and nobody wants to build the machinery that runs it.

Anthropic offers two ways to build with Claude, and each matches one part of the product. The Messages API gives direct model prompting access, and it is best for custom agent loops and fine-grained control, so it suits the chat window. Claude Managed Agents is a pre-built, configurable agent harness that runs in managed infrastructure. It is best for long-running tasks and asynchronous work, which describes the background reports. For those, the team configures an existing harness instead of writing one.